**Q: How do I run the quick legal triage command in the product-legal plugin, and what comes back?**

Pass the question as the argument to the `is-this-a-problem` skill, which belongs to the product-legal plugin in Anthropic's anthropics/claude-for-legal repository on GitHub:

```
/product-legal:is-this-a-problem "Can we use customer logos on the pricing page?"
```

The skill instructs Claude to load your risk calibration, pattern-match the question against it, check for common traps and answer in one minute. That answer is one of three calls: ✅ Fine, ⚠️ Needs a look or 🛑 Hold. One sentence explaining why goes with the call. When the call is ⚠️ or 🛑, Claude is also told to name the next step.